# Design note: token limits and counts in a Messages API client

This note sets out how our client for the Claude Messages API (`POST /v1/messages`) treats `max_tokens` and reported token usage.

**Validation.** `max_tokens` is the most tokens that will be generated before stopping. The client accepts any number from 0 upward and stores the upper bound per model, because models differ in the maximum value they allow. A reply shorter than the limit isn't flagged, since the model may stop early.

**Zero is a valid input.** A request with `max_tokens` equal to `0` populates the prompt cache and generates no response. The client exposes this as a cache-warming call, and the validator must let the value through.

**No assertion that usage stays under the limit.** A check such as `usage.output_tokens <= max_tokens` would raise false alarms. The limit is applied separately to each call to the requested model, and a request that uses server tools can make more than one such call. As an illustration, with `max_tokens` at 1,000, two model calls of 800 tokens each both respect the cap while adding up to 1,600.

**Citation text is excluded from estimates.** A `content_block_location` citation points to a range of blocks in a source's `content` array. Its `cited_text` is the whole of `content[start_block_index:end_block_index]` joined together, never part of one block, as a text block is the minimal citable unit. That field is not counted toward output tokens, and sending it back in subsequent turns adds nothing to input tokens. Our estimator skips it in both directions.